An MBA student has a company's annual report open and wants only three parts: what the business does, what could go wrong, and management's commentary on results.

In the `edgartools` Python package, as described by the `edgartools-sec-data` skill in anthropics/cwc-workshops, `filing.obj()` returns a rich object for a 10-K or 10-Q with sections and financials. A 10-K's sections are indexed by item number, while 10-Qs use Part/Item naming.

```python
from edgar import Company

filing = Company("NVDA").get_filings(form="10-K").latest()
tenk = filing.obj()

business = tenk["Item 1"]
risk_factors = tenk["Item 1A"]   # Risk Factors text
mda = tenk["Item 7"]             # Management's Discussion & Analysis

text = filing.text()
```

`filing.text()` gives the plain text of the whole filing, useful for searching. Because sections are long, the skill tells the agent to extract what is needed rather than paste whole sections into its reply.